Omni borrowed two ideas from Anthropic's work, according to Chris of Omni in "The Claude Code guide for startups" (August 20, 2026). The first was Anthropic's file-versus-embedding approach, which he said "emboldened us to keep things simple in our own product" and avoided a lot of the complexity that would have come from a RAG pipeline. The second came from seeing how Claude Code's harness enabled users to do things in parallel; Omni adapted some of those concepts into its own UI.